`acted_through` is an optional field on the `claude_chat_updated` activity in the Claude Compliance API feed (`GET /v1/compliance/activities`). It names the software known to have made the update on the actor's behalf. The value `claude_tool` means the chat was renamed through Claude's built-in tool for renaming chats. In that case the actor is the chat's owner, and the IP address and user agent are placeholders: `0.0.0.0` and `UNKNOWN`. The value does not show whether the owner asked for the new name or approved it.